Every vault at a bike-share company comes from one template that either hides it behind a private endpoint or blocks all traffic except the office. The engineer adding a company-held key to the Claude-powered rebalancing assistant needs to know which variant can work.

Customer-managed encryption keys (CMEK) with Azure Key Vault set two network rules. First, `publicNetworkAccess` must be `"Enabled"`, because private endpoints aren't supported; that rules out the first variant. Second, `networkAcls.defaultAction` must be either `"Allow"`, or `"Deny"` with Anthropic's outbound IP addresses listed in `ipRules`. The office-only variant can work once those addresses are added.

To see the current values:

```bash
az keyvault show --name <your-vault-name> \
  --query "{pub:properties.publicNetworkAccess, net:properties.networkAcls.defaultAction, ipRules:properties.networkAcls.ipRules}"
```

With `"Deny"` in place, the engineer must also run the `az keyvault key` commands from an address that the vault allows, such as the office.